**How to start with AI in an enterprise, according to Epic's Seth Hain**

When Anthropic's Jonathan Dahlberg asked what advice he would give enterprise leaders who were just getting started with AI, Seth Hain, SVP of R&D at the healthcare technology company Epic, named two things. The exchange took place at Anthropic's "The Briefing: Enterprise Agents."

**Step 1: Spend time in it yourself.** Hain's first point was that leaders need to be spending time with AI. He extended this beyond the office: the time should be spent at work and also personally. For leaders who were not doing so, he said, "that needs to change right now."

**Step 2: Review governance.** His second point was to look closely at the organization's governance processes and make sure they contain no unnecessary roadblocks. The target he named was roadblocks that are unnecessary.

**The analogy behind step 2.** Hain illustrated the point with a hypothetical organization and Excel. He imagined it saying: "We don't really give Excel out to our employees—we don't trust that they have enough understanding of math and stats to be able to use it to analyze data, so we don't provide it to them." In his view everybody would agree that such a policy would not be a recipe for success long-term, and he said the same goes for AI.

Hain condensed both steps into a single instruction: "Start with leadership, and open the door to exploration."